**Recipe: producing `schema_enforcement_failed` in a test**

`schema_enforcement_failed` can be forced on a Claude model that returns it (models later than Claude 5.5 can). Send a short prompt with this raw JSON schema:

```json
{
  "type": "object",
  "properties": {
    "next": { "$ref": "#" }
  },
  "required": ["next"],
  "additionalProperties": false
}
```

Every object has to contain another object, so no JSON satisfies it. Set `max_tokens` to 1,024 or more, or the request can stop at that limit first. Structured outputs doesn't support recursive schemas; the Claude API accepts this one, and it should serve only for this test.